"Ship Code Faster with Claude Code on Vertex AI" is a technical webinar that Anthropic lists as on demand on its claude.com site. It walks through the capabilities of Claude Code and explains how to set it up on Vertex AI from Google Cloud. Live demonstrations show Claude Code handling real coding tasks end to end. The session also answers some of the top questions that the developer community has about building with Claude on Vertex AI.